# Five Questions Engineers Ask Before Adding Subagents to Claude Managed Agents

**Does every agent need a session of its own?**
No. In a multiagent session of Claude Managed Agents (beta), one agent acts as the coordinator and hands work to other agents, called subagents, inside a single session.

**Are the subagents sandboxed from each other on disk?**
They are not. The coordinator and all subagents use one container and one filesystem.

**Then what is kept separate?**
The conversation and the configuration. Every agent runs in a thread, which is an event stream whose context is isolated from the other threads. A thread holds its own conversation history. Its model, system prompt, tools, MCP servers and skills come from the config of the agent running in it. Two agents in the same session can therefore use different models and different tools while looking at the same files.

**How much scheduling logic does the application have to supply?**
None. The coordinator receives delegation tools automatically and chooses for itself when to call them. The client code keeps the shape it has for a single agent: it creates one session and reads one stream.

**Is there a separate beta header for the multiagent feature?**
There is no extra header. The SDK attaches `managed-agents-2026-04-01` to every `client.beta.agents.*` and `client.beta.sessions.*` call on its own, and that header is enough for multiagent. This Python SDK call starts a session for a coordinator `agent` in an existing environment `env` without setting any header by hand:

```python
session = client.beta.sessions.create(
    agent=agent.id, environment_id=env.id, async_tools={"type": "enabled"},
    budget={"type": "limit", "max_list_cost": {"amount": "2500", "currency": "USD"}},
)
```

The budget amount is in cents, so `"2500"` caps the session at $25.00, workflow runs included.